The artifact style guide for the Claude for Manufacturing plugin, `shared/artifact-style.md`, states that "The artifact is additive, never a replacement." An artifact here is an HTML page that one of the plugin's skills builds. Producing one does not remove the chat reply: the user still receives the short answer in the conversation, and turns to the page for the full picture.